**Questions and answers: interrupted and resumed work in Claude Code 2.1.339**

Claude Code 2.1.339, released on December 7, 2026, changed what happens in several cases where work could not go on as planned.

*What happens when I resume a Code Mode session somewhere Code Mode is off?*
Before this release the resume was refused. Since 2.1.339 the session usually moves to the ordinary tools. The move is for good, so think before resuming such a session in a place without Code Mode. The word "usually" matters too, because the move is not promised in every case.

*A server error cut off a response in my `claude -p` job. Does it recover?*
On Vertex and Foundry, recovery was improved for this case. Both `claude -p` and subagents started to wait between retries, and they keep retrying up to the retry limit. The improvement was reported for those two platforms.

*Auto mode's safety check could not run. Will the action be refused?*
Less often than before. The release widened the cases in which auto mode asks you instead of refusing. You may be asked about an action, or about a new host that a sandboxed command is trying to reach.

*I rewound a session in the VS Code extension. Where did the later messages go?*
In the panel's new look, which the `claudeCode.newLook` setting controls, they are in an archived copy. The rewound session continues in the tab you were already using.